**The portal flagged something in my plugin as "Will be refused," but it's still letting me continue. What happens if I go ahead and submit?**

The submission goes through, but that version gets refused afterward. In the Claude plugin directory's validation report, **Will be refused** marks a finding whose result is "Refused after you submit." Unlike a **Blocking** finding, it doesn't stop you from submitting in the developer portal. The scan, which checks the plugin's files again and runs a security scan after submission, then refuses the version. It stays refused until you either fix the problem or win an appeal. If you can correct the issue now, push the fix and select **Re-validate** on the **Source** step before submitting.